A tutoring marketplace saves the credential that it receives when a language school connects in the morning. By lunchtime the saved value no longer works, and the developer's stopgap is emailing the school to ask it to click through the approval again.

This is expected in Linked billing (beta on the Claude API), where customers pay through their own Claude organization. Every connection gives your app an access token for its customer. The token can bill only that customer, and it expires within 1 hour.

A refresh token replaces the emails: it gets new access tokens without asking the customer again. To receive one, turn on **Offline access** on the OAuth app's **Permissions** tab in the Claude Console and ask for `billing:attribution offline_access` at approval. A school that is already linked must approve once more to provide it.